**Two product squads, one shared pile**

A meditation app has one squad writing guided scripts with the Claude API and another building a sleep-story feature. Everything runs in the space that the company's Claude Console organization started with. The squads prefix file names with "scripts-" and "sleep-" to tell their work apart, and neither has a budget of its own.

Workspaces replace the prefixes. Every Claude Console organization has a default workspace, which is where both squads have been working. An administrator can add more, such as one for each team or environment.

Here the administrator adds one workspace per squad. A workspace that is added can have its own members, its own spend limits and its own rate limits, so each squad gets its own people and limits. Files and batches stay in the workspace where the request that created them ran.